**So I've been patching broken tool arguments in cloud session transcripts by appending closing braces until they parse. It mostly works! Is there a cleaner way?**

There is: fetch the complete input. On the Compliance API's remote session messages endpoint (Claude Enterprise), `tool_use_input_max_bytes` caps each `tool_use` input at 10,000 bytes by default. An input cut off at the cap is not valid JSON, and extra braces can't restore the missing bytes.

Check the block's `truncated` flag before parsing, and parse only the untruncated blocks. For a block marked `"truncated": true`, either skip parsing or raise the cap and request the transcript again. Passing `tool_use_input_max_bytes=-1` asks for the server maximum of about 1 MiB per string. Check the flag again after the refetch.